`/draft` and `/edit` are two slash commands in the Tinydot plugin for Claude, and each operates on a page within a tinydot site. The first, `/draft`, creates a new page. The second, `/edit`, edits a page that already exists in the site.